**Month-end chargeback in a single call**

*For month-end close I'd like all of a 31-day month from the Usage and Cost Analytics API, split by project and by six of our project tags. Feasible?*

The month fits, but six tags don't. When a request groups by project or project tag (beta, header `analytics-usage-cost-2026-08-24`), it can span 31 days only under two conditions: `time_bucket_width` is `1d` or left unset, and `group_by[]` holds no other dimension, such as `model`. A request of that shape accepts up to 5 project tags in `group_by[]`. A sixth tag returns a `400` error, and so does a range longer than 31 days. Drop one tag or move it to a second request, and include `ending_at` if you set `time_bucket_width`.